`tracer_provider` and `traces` are two keys of the `open_telemetry` dict accepted by the Anthropic Python SDK's `Anthropic(...)` constructor. Setting `tracer_provider` makes the client use that specific OpenTelemetry provider. Setting `traces` to `{"content_mode": "content"}` makes the client record content on its spans. Note the nesting: `content_mode` sits inside `traces`, one level below `tracer_provider`.

```python
from anthropic import Anthropic

client = Anthropic(
    open_telemetry={"tracer_provider": provider, "traces": {"content_mode": "content"}}
)
```

Here `provider` is a configured OpenTelemetry `TracerProvider`.